A freelance reporter, Amara, has found a Reddit post that might become a story. She needs to read the whole thing with its replies, learn more about the account that wrote it, and decode the slang that fills the thread.

Three features of Reddit MCP Buddy, a Claude Desktop plugin in the Claude marketplace, match those three needs. The plugin can get full post details including comments, which gives Amara the post and the discussion under it. It can analyze user profiles with karma and post history, so she can see the author's karma and what the account has posted before. It also helps users understand Reddit culture and terminology, which addresses the unfamiliar slang.

The plugin's listed tools include `get_post_details`, `user_analysis` and `reddit_explain`.